**Terminate, refresh and New tab in the MCP Inspector's Active Sessions**

Terminate is the action in the MCP Inspector web client's Active Sessions list, which shows the connections held by the backend, that closes a session's connection. Doing so ends the session's stdio server process and drops the session from the list. Any tab still attached is told that the connection was terminated. Two other controls are available: the refresh button re-reads the list, and New tab opens another Inspector tab that has its own session.